**I committed `autoMemoryDirectory` to our repo's `.claude/settings.json`. A colleague says Claude Code only reads that key from user settings. Is that right?**

No. `autoMemoryDirectory`, which moves Claude Code's auto memory out of the default per-project folder, is accepted in all four settings files: user (`~/.claude/settings.json`), project (`.claude/settings.json`), local (`.claude/settings.local.json`) and managed settings deployed by an organization.

Your colleague may be thinking of the condition attached to two of those files. When the key comes from project or local settings, Claude Code applies the same workspace trust rule it uses for hooks before honoring it. The reason is that a cloned repository can ship those files, so their contents are not necessarily something you wrote.